`truncate_to_last_compaction` is a Python helper in the Claude Cookbook's agentic search harness for the Messages API, used with server-side compaction (beta `compact-2026-01-12`). It searches the messages backwards for the latest block whose `type` is `"compaction"` and drops the history before it. The original user prompt, `messages[0]`, is always kept so the request still starts with a user turn.

```python
def truncate_to_last_compaction(messages: list[dict]) -> list[dict]:
    for mi in range(len(messages) - 1, 0, -1):
        content = messages[mi].get("content")
        if not isinstance(content, list):
            continue
        for bi in range(len(content) - 1, -1, -1):
            blk = content[bi]
            if isinstance(blk, dict) and blk.get("type") == "compaction":
                trimmed = {**messages[mi], "content": content[bi:]}
                return [messages[0], trimmed, *messages[mi + 1 :]]
    return messages
```